An IT administrator who wants Claude Desktop on 3P to reach Claude models on Microsoft Foundry without preparing each device can authenticate with an API key. The administrator copies the key of the Foundry resource and puts it in the app's managed configuration, and devices need no other preparation for this approach. Everyone then uses one shared, long-lived secret instead of signing in individually. The configuration key that carries the value is `inferenceFoundryApiKey`.